`GET /v1/organizations/plugins/{plugin_id}/versions/{version}/content` is the Plugins API endpoint that downloads a plugin version's files as an archive. In a Claude Enterprise organization that uses a customer-managed encryption key, those files are encrypted with the key. While it is unavailable, the download returns status `400` with the error code `cmek_key_disabled` or `cmek_key_network_blocked`.